**Fresh content under an unchanged tag name**

An install of a Claude Code plugin dependency can deliver different content than an earlier install did, even though the tag name is still, say, `secrets-vault--v2.1.0`. Claude Code skips its outdated cached copy and fetches the commit that the tag currently marks. The change reaches a user at the next install. The maintainer action that produces this result is force-moving the release tag, which reassigns an existing git tag to another commit.